The Microsoft Clarity Skills - Automations.app plugin has 14 skills, and according to its Claude marketplace listing they span these topics: aggregate click and scroll heatmaps, session-review planning, segmentation, rage and dead clicks, mobile UX, accessibility, privacy, CRO (conversion optimization), GA4 comparison, funnel diagnosis, experiments and reporting. The skills are built around Microsoft Clarity, and the developer is Automations.app.